**Org invite states: just pending and accepted, or are there more?**

There are four. In the Claude API's beta organization endpoints, an invite is represented by a `BetaOrganizationInvite` object, which is what Create Invite (`POST /v1/organizations/invites`) returns. Its `status` field holds one of `"accepted"`, `"deleted"`, `"expired"`, or `"pending"`. Code that branches only on `"pending"` and `"accepted"` would miss invites whose status is `"deleted"` or `"expired"`, so cover all four values. The related time fields are on the same object: `expires_at` gives the expiry time as an RFC 3339 datetime string, and `accepted_at` gives the acceptance time or null.